**Does the Python Claude Agent SDK repo come with anything that helps write release notes?**

Yes. The anthropics/claude-agent-sdk-python repository on GitHub, home of the Python SDK for Claude Agent, includes a custom command file at `.claude/commands/generate-changelog.md`. Its frontmatter, the metadata block at the top of the file, describes it as "Generate changelog for a new release version":

```
description: Generate changelog for a new release version
```

The body of the file is a prompt addressed to Claude. It opens with "You are updating the changelog for the new release." and goes on to explain how to edit CHANGELOG.md and commit the result.